A comic publisher runs many script-checking jobs, and each one gets its own pasted copy of the character canon mixed in with working notes. The copies have drifted apart.

Claude Managed Agents handles this with two memory stores per session. A memory store (beta) is a collection of text documents that persists across sessions. The canon goes in one read-only store attached to all sessions, the pattern for standards, conventions and domain knowledge. Working notes go in each session's own read-write store, kept separate. In Python:

```python
session = client.beta.sessions.create(
    agent=agent.id,
    environment_id=environment.id,
    resources=[
        {"type": "memory_store", "memory_store_id": canon_store.id, "access": "read_only"},
        {"type": "memory_store", "memory_store_id": job_store.id, "access": "read_write"},
    ],
)
```

State `read_only` explicitly, because the default is `read_write`. Both stores count toward the limit of 8 per session and must be attached at creation.